The `/written-consent` skill in the corporate-legal plugin of Anthropic's claude-for-legal repository addresses house positions, meaning a company's own recorded answers to state-law consent questions such as unanimity, notice or signature form. If `~/.claude/plugins/config/claude-for-legal/corporate-legal/CLAUDE.md` records one, Claude is to apply it and note the legal backstop being relied on. The skill also has Claude add a short "State-law notice" block to its output that summarizes what was confirmed or flagged.